Tomás tests software for a company that makes a Windows video app. He builds the latest code without errors, launches the program, and gets this message in place of a window:

```
The code execution cannot proceed because sdk.dll was not found.
```

The app uses the Zoom Video SDK for Windows. The Zoom plugin's Build Errors Guide, in Anthropic's knowledge-work-plugins repository, says this happens when the SDK's DLLs are not in the output directory, the folder where the built program is placed.

It offers two remedies. One is a Post-Build Event, a command that Visual Studio runs after the build, which copies the SDK binaries across:

```cmd
xcopy /Y /D "$(SolutionDir)SDK\bin\*.*" "$(OutDir)"
```

The other is to copy all DLLs from `SDK\bin\` to the output directory by hand, not only `sdk.dll`.